Because a startup's requirements change over time, an agent system that must be redesigned from nothing throws away earlier progress. The remedy is a modular design, in which parts can be exchanged and new capabilities added while the rest of the system stays in place. Anthropic recommends adopting that design at the very beginning, listing "Build with modularity from the start" among its guidelines in "Building AI agents for startups".